**Q: Claude in Google Sheets: what does it do?**

Three things. Claude for Google Sheets builds financial models, analyzes your data, and pulls in live numbers from your data sources. It is the spreadsheet part of Claude for Google Workspace, the add-on in beta that also covers Google Docs and Google Slides. An analyst could, for example, ask it to build a financial model in an open spreadsheet, bring live numbers in from their data sources, and then analyze the resulting data.